**Direct call or code call: which one can I answer later?**

*Our invoice reconciliation tool on the Claude Messages API takes several minutes. I figured async tools cover it no matter how the call arrives, including from scripts Claude writes.*

They cover only one of those paths. Async tools let you answer a call at once with `status: "running"` and send the outcome later, but only when Claude itself calls the tool. A call made by Claude's code through programmatic tool calling can't be async and needs a final result.

You control the path in the tool's definition. Either put this field in it:

```json
"allowed_callers": ["direct"]
```

or omit `allowed_callers` altogether. Both choices make Claude call the reconciliation tool directly, so your application can give it a running result.